**How can I see who's hitting their cap?**

*We set spending limits on Claude Enterprise last month, and I'd like to know whether they're getting in people's way. Is there a view for that? We don't have usage-based seats, if it matters.*

Look at the "Blocked by a spend limit" section at the top of Organization settings > Usage. It shows how spend limits are affecting your organization.

Your seat type does matter. "Blocked by a spend limit" is built for usage-based Enterprise plans, and organizations without usage-based seats get a narrower view. In your case it will show only how many members are blocked or near their limit right now.